**Q: With a 30-day retention period, is a conversation wiped at the exact moment day 30 ends? And is everything always removed?**

The timing isn't exact. Under custom data retention in the new unified Claude experience (Chat and Cowork unified, on Enterprise plans), deletion happens after the period ends rather than at a precise moment. With the 30-day minimum, for example, deletion comes at some point after those 30 days have passed. Deleted data is removed from Anthropic's back-end systems.

There are two exceptions, the same ones that apply to chat. Anthropic may retain content that its trust and safety systems have flagged, and it may retain content as required by law.